**The tool use message in structured data extraction**

A tool use message is the response in which Claude on Amazon Bedrock calls a tool. When the tool exists only to extract structured data, this message contains the extracted JSON as the call's arguments. The server has sent a prompt asking Claude to analyze some data and call a specific tool, and the tool use message is the result it was waiting for. The application takes the data and ends the conversation. No follow-up message to Claude is needed.